The SumUp plugin for Claude carries reference documentation for SumUp's terminal solutions, the group of integrations listed separately from server SDKs and online options. Its marketplace listing names five: the Android Reader SDK, the iOS Terminal SDK, Tap to Pay, the Cloud API and Payment Switch. They count among the 18 integration types that the plugin documents.